# `description` versus `metadata` on an Anthropic memory store

The `anthropic_beta_memory_store` resource in the Anthropic Terraform provider manages a container for agent memories. Of its four optional arguments (`betas`, `deletion_protection`, `description` and `metadata`), two record information about the store. They have different audiences.

| | `description` | `metadata` |
|---|---|---|
| Type | String | Map of String |
| Purpose | Free text saying what the store contains | Key-value pairs for the owner's own use |
| Seen by the agent | Yes, in its system prompt when the store is attached | No |
| Limits | Up to 1,024 characters | At most 16 pairs; keys 1 to 64 characters; values at most 512 characters |

Because the description reaches the agent's system prompt, its wording should be useful to the agent. A sentence explaining that the store holds runbooks to consult before acting belongs there. Metadata suits bookkeeping, such as recording which end user the store belongs to. Anything placed in `metadata` stays out of the agent's view, so it cannot serve as instructions.

The two fields behave alike in one respect. The resource has four read-only attributes, `archived_at`, `created_at`, `id` and `updated_at`, and an edit to either `description` or `metadata` moves `updated_at`. Changing `name` moves it too, as does archiving the store. Changes to the memories inside the store leave `updated_at` as it was, so the attribute does not show when a memory was last written. Both `updated_at` and `created_at`, which records when the store was created, are RFC 3339 timestamps.